The `user.define_outcome` event starts a graded loop in a Claude Managed Agents (beta) session: the harness grades each iteration against the rubric you supply, and the agent revises until it passes. It is the default kickoff whenever the job is one checkable deliverable, such as an artifact, a report or a PR. It takes the place of `user.message` at kickoff, so one of the two is sent and never both. In TypeScript, where `STARTER_RUBRIC` is a string of criteria:

```typescript
await client.beta.sessions.events.send(session.id, {
  events: [
    {
      type: "user.define_outcome",
      description: "Write a competitor-pricing report as report.md",
      rubric: { type: "text", content: STARTER_RUBRIC },
    },
  ],
});
```